**Worked example: filling in the pre-ship checklist for a folded subagent**

Suppose a team is using Anthropic's single agent loop kit (`anthropics/single-agent-loop-kit` on GitHub) to fold one of its subagents into the main agent, which means turning it into a skill and tools. The team copies `skill/templates/skill-template.md` and writes each part: the `name` and `description` fields in the YAML frontmatter, the title section, and the sections "How to do it", "Rules and why" and "Reference".

At the bottom of the file sits a checklist inside an HTML comment:

```html
<!--
Before this ships:
- Owner (a named person):
- Eval that covers it (path):
- With and without test: score with the skill ___, without ___. If they match, delete the skill.
- Came from subagent / prompt (path at the commit before the fold):
-->
```

For the first line, the team writes down one person's name, since the template specifies a named person as owner. On the second line it enters the path of the eval that covers this skill. The fourth line takes the path of the old subagent or prompt as it stood at the commit before the fold.

The third line requires a measurement. The team scores the agent with the skill and then without it, and writes a number in each blank. If both runs come back with the same score, the template's instruction is to delete the skill, however complete its other sections are. This fits the kit's wider method, in which every change is scored on the same eval before and after, and a subagent goes away only when the numbers say its replacement holds.